**Worked example: changing the default of the `engineering-tools` marketplace**

An administrator at a Claude Enterprise organization manages an organization-owned plugin marketplace named `engineering-tools`. She wants one organization-wide installation setting to cover its Plugins without configuring each one. The Claude API's Plugins API offers this through Update Plugin Marketplace, `POST /v1/organizations/plugin_marketplaces/{marketplace_id}`, which sets the marketplace's default installation setting.

The body parameter `default_installation_preference` accepts `required`, `auto_install`, `available` or `not_available`. She picks `auto_install` and sends `{"default_installation_preference": "auto_install"}`. The reply is a `BetaPluginMarketplace` object with status 200:

```json
{
  "id": "marketplace_01HxQ3v9KpZ2mTn8RwLc4Ys7",
  "created_at": "2026-03-14T09:26:53.589793Z",
  "default_installation_preference": "auto_install",
  "last_sync_ended_at": "2026-03-14T09:26:53.589793Z",
  "last_sync_read_sha": "9fceb02d0ae598e95dc970b74767f19372d61af8",
  "name": "engineering-tools",
  "owner": {
    "type": "organization"
  },
  "source": "directory",
  "sync_status": "success",
  "type": "plugin_marketplace"
}
```

From this point, each Plugin in `engineering-tools` that lacks its own setting has `auto_install` as its organization-wide setting. A Plugin that joins the marketplace next month without its own setting gets `auto_install` as well.

Suppose she later wants to undo the choice. She can call the method again with a different value, such as `available`, but she cannot return the marketplace to having no default, because a default that has been set can be changed and not removed.

Had the call failed, she would read `error.details.error_code` in the response body. The method's listed code is `sandbox_egress_restricted`, sent with HTTP status 403, and the general HTTP errors are also possible.